Where should a market-research startup host an agent that reads product reviews in Italian, Arabic and Simplified Chinese? The founders have settled on building with Managed Agents but have not picked a platform, and they want one where all three languages are covered.

Three platforms list Claude's multilingual support as Available through Managed Agents: the Claude API, Claude Platform on AWS, and Claude Models on Google Cloud (Anthropic managed). On each of the three, the listing covers all models, and the support is always on.

The other four platforms list only the Messages API for multilingual support. They are Amazon Bedrock, Amazon Bedrock (bedrock-runtime), Claude Models on Google Cloud (Google managed), and Microsoft Foundry. The founders therefore choose among the first three. Whichever they pick, the agent gets the best results from reviews submitted in their native scripts rather than in transliteration.